**`limit`, `page` and `next_page` on List Review Cases**

`limit` sets how many compliance review cases the Claude API's beta endpoint `GET /v1/compliance/review/cases` returns per page, from 1 to 100, with a default of 20. `page` takes an opaque cursor copied from the previous response's `next_page`, and leaving it out gives the first page. A cursor is valid only with the filters and sort order of the request that produced it. `next_page` is null on the last page. A page may be short or even empty while `next_page` still has a value.

```
GET /v1/compliance/review/cases?limit=100&page=<next_page>
```